To confirm that token generation is right in a Zoom Video SDK app, check three things. First, the server creates the JSON Web Token (JWT). Second, the claims `app_key`, `role_type`, `tpc`, `iat` and `exp` pass validation. Third, the topic that clients use when joining is the same as the value in the topic claim, `tpc`. These checks make up the token step of the Video SDK 5-Minute Preflight Runbook in the partner-built Zoom plugin, found in Anthropic's `knowledge-work-plugins` repository.